**Worked Example: One Quote Through the PandaDoc Plugin for Claude**

This illustration follows a salesperson using the PandaDoc plugin from the Claude marketplace. The scenario is hypothetical, and each component behaves as the plugin's listing describes it.

**The session opens.** The plugin includes a component called `SessionStart`, which runs at the start of a session.

**A product question comes up.** The salesperson is unsure how to configure a PandaDoc feature. The `pandadoc-documentation` skill suits this, since it answers product and developer questions using PandaDoc's current Help Center and developer documentation.

**A quote template is built.** With `pandadoc-html-design`, the template is designed as HTML and then checked to see whether it converts into editable content. Suppose the check returns one error and one warning. The skill fixes both, because it treats warnings as well as errors as things to resolve before the template is created.

**The quote waits.** Some time later, this quote and several other documents remain out for signature. The `pandadoc-followup-list` skill sweeps them all and ranks them on two measures, time spent waiting and worth. It drafts one follow-up message per document, and sending those messages as PandaDoc reminders comes after the drafting.

**A contract is signed.** Once the deal has produced a signed contract, `pandadoc-contract-register` can include it in a register. The entry holds counterparty, dates, value and negotiated provisions, taken from PandaDoc's extracted metadata. Every value is labelled with its confidence, so the salesperson can see which entries are more certain and which are less.